# Scenario: an exposed key while the Compliance API is switched off

A tenant administrator for Claude for Government has turned off the **Compliance API** setting on the tenant Config page. Later that day, a colleague reports that a key for the API was pasted into a shared chat.

With the setting off, every request to `/gateway-api/v1/compliance/activities` gets a 400 error, even when it uses a key that worked before the change. The administrator still revokes the exposed key, which is possible because listing and revoking existing keys remain available in both the organization and tenant admin portals while the setting is off. A key is revoked on the page where it was created.

Issuing a replacement has to wait. As long as the setting is off, nobody can create a key for this API in either portal.

The exposed key came from the tenant admin portal, so its replacement counts against that portal's limit of 50 active keys. The limit covers keys created there whatever they read, and it is separate from the limit that each organization has.

Key activity has its own event types in the audit feed: the credentials category includes `api_key.created` and `api_key.revoked`. A review of administrative changes can also draw on neighboring categories. Seat and tier events include `seat_allocation.set`, `seat_allocation.tier_assigned`, `seat_tier.created` and `seat_tier.updated`, and configuration events include `org_config.capabilities_set`. Reading any of them requires the **Compliance API** setting to be on.